# Checklist: Confirm Tracing Support Before Changing Cloud or Model

Moving a Claude workload to another platform or model can change which OpenTelemetry traces are available. SDK tracing is set up in application code, and API tracing is set up by adding a destination in the Claude Console or with the Admin API. Run these checks before the move.

**1. Check the target platform.** The feature is listed as stable on every platform below, but API tracing is narrower.

| Platform | Feature status | API tracing, alone or with SDK tracing |
| --- | --- | --- |
| Claude API | Stable | Yes |
| Claude Platform on AWS | Stable | Yes |
| Claude Models on Google Cloud (Anthropic managed) | Stable | Yes |
| Claude Models on Google Cloud (Google managed) | Stable | No |
| Amazon Bedrock | Stable | No |
| Amazon Bedrock (bedrock-runtime) | Stable | No |
| Microsoft Foundry | Stable | No |

**2. On a "No" row, look up SDK tracing.** Its platform availability is defined separately. It requires installing the Anthropic SDK and registering a tracer provider, with no special permission, and it sees only clients that use that SDK.

**3. Check the target model.** These models are supported:

- Fable: `claude-fable-5-2`, `claude-fable-5-1`, `claude-fable-5`
- Mythos: `claude-mythos-5-2`, `claude-mythos-5-1`, `claude-mythos-5`, `claude-mythos-preview`
- Opus: `claude-opus-5-6`, `claude-opus-5-5`, `claude-opus-5`, `claude-opus-4-8`, `claude-opus-4-7`, `claude-opus-4-6`, `claude-opus-4-5-20251101`
- Sonnet: `claude-sonnet-5-6`, `claude-sonnet-5-5`, `claude-sonnet-5`, `claude-sonnet-4-6`
- Haiku: `claude-haiku-5-5`, `claude-haiku-4-5-20251001`

For example, a team that relies on API tracing keeps it when moving from the Claude API to Claude Platform on AWS, and loses it when moving to Amazon Bedrock.